**Q: `MessageCreateParams::new` in the Rust SDK is positional. Does max tokens come second or last? Targeting Bedrock.**

Last. The order is model ID, then messages, then max tokens. For Claude in Amazon Bedrock on the `bedrock-mantle` endpoint, the client comes from the `anthropic::platforms::bedrock_mantle` module, whose `ClientBuilder::from_env()` you chain with `.region()` and `.build()?`:

```rust
use anthropic::{
    platforms::bedrock_mantle,
    types::messages::{MessageCreateParams, MessageParam},
};

let client = bedrock_mantle::ClientBuilder::from_env()
    .region("us-east-1")
    .build()?;

let question = MessageParam::user("Hello, Claude");
let params = MessageCreateParams::new("anthropic.claude-opus-5-5", [question], 1024);
let message = client.messages().create(params).await?;
println!("{}", message.text());
```

That request goes to Claude Opus 5.5 with a limit of 1024 tokens, and `message.text()` returns the text of the reply. Add the crate with `cargo add anthropic --features bedrock`.